**Q: I've used a few market data integrations before, and I'm assuming the Aiera plugin for Claude only deals with individual companies, with nothing at the index or sector level. Is that right?**

No, that is mistaken. The Aiera plugin in the Claude marketplace, which provides access to Aiera's financial data APIs, includes three tools for indexes and sectors. Two of them concern indexes: `get_available_indexes` and `get_index_constituents`. The third, `get_sectors_and_subsectors`, concerns sectors and subsectors. These three are part of the plugin's 18 tools and sit alongside others for equities, filings, events, watchlists and company documents, such as `find_equities` and `find_filings`.